Brand token extraction is the step in the smb-onboard skill of Anthropic's Small Business plugin where Claude gathers a business's colors and font from its website. Claude is told to pull the two or three colors that actually recur across the site, usually visible in a header, a button or a logo background, along with any font-family declared in the page's own stylesheet. It extracts only what is structurally present in the site's CSS or repeated markup, and it is not to invent a palette from a single photo.